**Turning nonprofit spreadsheets into a story funders will read**

A nonprofit often holds spreadsheets of outcomes but lacks a document that makes donors, board members and funders care about them. Claude can close that gap: given raw program data and participant results, it writes a narrative with charts, stakeholder-specific insights and success stories drawn from real outcomes. An after-school tutoring organization, for instance, could turn test scores and attendance records into its annual report. Claude Academy covers this task under the title "Write an impact report" and estimates roughly 15 minutes for it.